Which organization should issue the link when an end customer on your Anthropic-hosted Microsoft Foundry deployment needs to reach the Verification Portal? It's the Claude API organization in which that customer's user profile was created. Foundry itself can't serve the request, because `POST /v1/user_profiles/{id}/action_urls`, the call that creates an enrollment link, isn't offered there.